A bank's small-business assistant has a slow credit simulation that users may run only three times per chat. To enforce the limit, the developer plans to delete the tool's definition from the request after the third run, while earlier simulations may still be reporting back.

For a conversation with async tools on the Claude Messages API, the definition should stay. On a model with mid-conversation tool changes, which are in beta, keep the custom tool's definition and withdraw the tool with a `tool_removal` block. Calls already made still accept late results, the results that arrive after a call's first answer. On a model without mid-conversation tool changes, the app handles it in its replies: each further call to the simulation gets a `failed` result that says the tool is no longer available.